When a Claude Managed Agents agent with workflows enabled starts a workflow run, the run follows a program authored by that agent. The program can call on saved agents named in `predefined_agents`, which are termed predefined agents, and it can define agents of its own that are not saved, termed inline agents. The beta Agents API refers to this agent-written program as the run's plan.